Amara tests a Mac app for remote design reviews. After her Wi-Fi drops and returns, a colleague who has left still shows in the attendee list, and one video tile stays blank once she reopens the window. She asks the developer where to look.

The app is built on the Zoom Video SDK, and the Zoom plugin in Anthropic's knowledge-work-plugins repository has a macOS troubleshooting guide that calls this a "Render or participant state mismatch". It prescribes two steps. First, reconcile UI updates with delegate event order, meaning that what the interface displays should be squared with the sequence in which delegate events arrive. Second, handle reconnect and window lifecycle transitions explicitly.

Amara's report involves both a reconnect and a reopened window, so the developer reviews the code for those two transitions and compares its UI updates against the event order.